**We require a tag key on new Claude projects, so I'm assuming the Admin API blocks my cleanup script from removing it. Right?**

That assumption is unsafe. In the project tags beta, an Admin API key with the project tag scopes can remove the value of a tag key that your organization requires on newly created projects. The restriction you have in mind applies to people in claude.ai, who can change that value but can't remove it.

Your script also can't learn the requirement from the API, because the Admin API doesn't say which tag keys are required. If the cleanup should leave required keys alone, give the script those key names yourself.